For a case study, a business school lecturer needs an example of an AI developer and a large customer reconciling two aims: the developer wants to stop its technology from being misused, and the customer wants to guard its own information. Uber's work with Anthropic's team on Enterprise Frontier Safeguards fits. In an interview Anthropic published on October 13, 2026, Uber's Chief Information Security Officer, Philip Martin, laid out both sides. Anthropic wants to prevent the misuse of its frontier models, while Uber needs to protect customer data, trade secrets and any other proprietary information. According to Martin, Enterprise Frontier Safeguards allow Uber to strike this balance: "the safeguards are in place, but our data is not accessible to Anthropic without our permission." He added that both companies have a deep focus on safety, though in very different contexts.